**I assumed setting `expiresInSeconds` on a Claude upload guarantees the file is deleted at that moment. Is that right?**

That assumption is wrong. File expiry in the Claude Files API isn't a guaranteed-deletion control. In the Anthropic PHP SDK, `expiresInSeconds` on `$client->files->upload()` (SDK 0.43.0 or later, no beta header) sets when the file expires, between 3,600 and 7,776,000 seconds after upload. Once the file has expired, a message that references it fails.

That failure shows that messages can no longer use the file, and you shouldn't read it as a promise of deletion. Before you rely on expiry for data handling, read the File expiration topic in Anthropic's Files API documentation on platform.claude.com.